**Improving an Agent Skill that is already in use**

Once an Agent Skill exists, real workflows rather than test scenarios should guide its changes. A developer hands genuine work to a Skill-loaded Claude instance and records difficulties, successes and surprising decisions. Those notes, along with the latest `SKILL.md` instructions file, go to the Claude instance that helps refine the Skill. After its suggestions are applied, similar requests show whether they worked. Continuing this loop as new situations come up is the observe-refine-test cycle.